`owner/*` is a wildcard form of the `repo` value in a Claude Code `github` marketplace source. It matches every repository under exactly the GitHub owner named before the slash. The form is valid only in the two marketplace policy lists, the `strictKnownMarketplaces` allowlist and the `blockedMarketplaces` blocklist, and it requires Claude Code v2.1.223 or later.

```json
{ "source": "github", "repo": "your-org/*" }
```